A school's lone IT technician, Marco, is working through a projector fault in a Claude conversation. Once he understands the problem, he needs to log it, and later he will need to change the record when the replacement part arrives. He would rather not copy his notes into another window each time.

According to its Claude marketplace listing, the Freshservice plugin lets users browse, create and update tickets, incidents and service requests in Freshservice without leaving their conversation. With the plugin added, Marco can look through the existing tickets to see whether the fault was already reported, create a new one if it was not, and update it afterward, all from the conversation where he was already working. The same three actions apply to incidents and to service requests, per the listing.